An engineering manager at a logistics company is deciding whether to move her coding agents to a newer model. She wants to know whether it finishes the same work in fewer steps or merely scores well.

Optiver, a global trading firm, measured this on its agentic coding suite, as reported in Anthropic's article "How to evaluate new models: four best practices from six teams." Optiver ran Claude Opus 5.5 and Claude Opus 5 at the same effort setting, high; effort governs how much a model reasons, checks and explores before answering. Opus 5.5 matched the judged quality of Opus 5 with 31% fewer agent turns and 21% fewer output tokens. Results on this suite vary more from run to run than on Optiver's trading-intern exam. To make the same comparison, she can hold effort fixed and record turns and tokens beside quality.